**Covering personal accounts on company computers**

A user who switches to a personal account on a company computer is outside the reach of a Team or Enterprise organization's settings for artifact apps (beta), since those hold only while the organization is selected in Claude. Admins who want restrictions that reach personal accounts too should use device policy (MDM), because its keys cover all accounts on that machine. When both layers are configured and disagree, whichever is stricter wins.